A security architect at an insurance company has standardized on Microsoft's security tools and will consider a new device product only if it works with them. She wants to know which tools connect and what each one receives. Tanium Cloud's Claude Marketplace listing says the product integrates with the Microsoft security stack in four ways. Tanium data and skills are surfaced in Microsoft Security Copilot. Endpoint telemetry, the data coming from devices, is streamed to Microsoft Sentinel. Microsoft Defender XDR is enriched by Tanium Cloud. Device posture is fed to Microsoft Entra ID Conditional Access. Each Microsoft product has its own role in that list, so the architect can match them one by one: Sentinel gets the telemetry stream, and Entra ID Conditional Access gets the posture information.